**`auth_success` and `auth_storage_failure`**

`auth_success` and `auth_storage_failure` are notification types that a Claude Code `Notification` hook can match. The first fires when authentication completes. The second fires in its place when your claude.ai sign-in from a terminal session completes but Claude Code can't save the new credentials to its credential storage. `auth_storage_failure` requires Claude Code v2.1.288 or later.